A ski resort's developer has lift-status tools running as an MCP server (a service that offers tools Claude can call) on a machine in the operations office. His plan is to forward a port on the office router so that Claude can reach it.

MCP tunnels on Claude Platform make the forwarded port unnecessary. They connect Claude to a private MCP server while nothing listens on a public port. The quickstart's sample server, for example, becomes reachable from Claude at `https://echo.<your-tunnel-domain>/mcp`.

The feature is in research preview, so his first step is to request access through the form at https://claude.com/form/mcp-tunnels. One distinction matters when he looks for instructions: MCP tunnels in Claude Enterprise have their own documentation, apart from MCP tunnels on Claude Platform. Since he builds on Claude Platform, he follows the Claude Platform pages.